Choosing what the agent builds in riv2025-long-horizon-coding-agent-demo, an archived Anthropic repository, comes down to one environment variable and one directory of prompts. The directory follows the pattern `prompts/{project-name}/` and needs nothing more than a `BUILD_PLAN.md` file, while `PROJECT_NAME` sets the name. The repository has a single example, `canopy`. Its onboarding guide refers to such a named set of prompts as a project.